**Q: I approved a command with a relative path and it ran in a different folder than I expected. How? (Claude Managed Agents, async tools beta.)**

Another call may have changed the shell's working directory while your confirmation was pending. With async tools, the agent calls tools from scripts, and other calls can keep running while one waits for you. Those calls can change three things that the waiting call may read: files, the shell's working directory, and the shell's environment variables.

Your confirmation covers the call's input. It doesn't cover the files or the shell state that the call reads once it starts. The command text you saw is what you allowed, but the folder it resolves against, the contents of any file it opens, and the variables it uses can all differ from what they were when the request appeared.